Composing a text message for a Claude Managed Agents session in Go means making two choices: what kind of event this is, and what kind of content it holds. The Anthropic Go SDK's beta namespace models each choice as a union type. The content choice is `OfText` on `BetaManagedAgentsUserMessageEventParamsContentUnion`, placed in `Content`. The event choice is `OfUserMessage` on `BetaManagedAgentsEventParamsUnion`, placed in `Events`.

```go
text := anthropic.BetaManagedAgentsUserMessageEventParamsContentUnion{
    OfText: &anthropic.BetaManagedAgentsTextBlockParam{Text: "Draft a changelog entry"},
}
msg := anthropic.BetaManagedAgentsEventParamsUnion{
    OfUserMessage: &anthropic.BetaManagedAgentsUserMessageEventParams{
        Content: []anthropic.BetaManagedAgentsUserMessageEventParamsContentUnion{text},
    },
}
params := anthropic.BetaSessionEventSendParams{
    Events: []anthropic.BetaManagedAgentsEventParamsUnion{msg},
}
```